Viktor wants his TypeScript agent to draft an upgrade plan and, once he has read it, carry out the work without prompts in the same session.

In the Claude Agent SDK, a TypeScript session that starts in `plan` mode can move to `bypassPermissions` later. He sets `allowDangerouslySkipPermissions: true` from the start and calls `setPermissionMode()` when he wants to switch.

```typescript
import { query } from "@anthropic-ai/claude-agent-sdk";

const q = query({
  prompt: "Plan the dependency upgrade",
  options: {
    permissionMode: "plan",
    allowDangerouslySkipPermissions: true
  }
});

// After reviewing the plan
await q.setPermissionMode("bypassPermissions");
```

While the session remains in plan mode, most edits made with Claude's file tools outside protected paths still reach his `canUseTool` approval callback. After the switch Claude has full system access, so Viktor runs this only in a controlled environment where he trusts all possible operations.